Having an approver on standby is the precondition for changing which Claude organization pays for a customer's requests. That person needs the Admin or Billing role in the destination organization. The reason is timing: nothing can bill the customer between the end of the old link and your exchange of the new approval's code, and such requests get refused. If you unlink on Monday and the approver acts on Wednesday, the refusals last that whole time. This interval is part of moving a customer to another organization in Linked billing, a Claude Platform OAuth beta feature.